**Q: My MCP tools are written for Cloudflare Workers. How do I try them on my laptop, and which address do I give people once it's published?**

Two Wrangler commands cover this, as shown in the `build-mcp-server` skill of Anthropic's mcp-server-dev plugin:

```bash
npx wrangler dev     # → http://localhost:8787/mcp
npx wrangler deploy  # → https://my-mcp-server.<account>.workers.dev/mcp
```

Running `npx wrangler dev` serves the MCP server locally at `http://localhost:8787/mcp`. When you're ready to publish, `npx wrangler deploy` puts it live and prints the URL, which has the form `https://my-mcp-server.<account>.workers.dev/mcp` for a project named `my-mcp-server`. That printed URL is the one that users paste into Claude.